**Can I make a Claude Code cloud session bill to my API key by adding it to the cloud environment?**

No. Cloud sessions in Claude Code always authenticate with your subscription credentials. Setting `ANTHROPIC_API_KEY` in the cloud environment doesn't override them, and neither does `ANTHROPIC_AUTH_TOKEN`.

This differs from running the Claude Code CLI yourself, where both variables rank above the subscription OAuth credentials from `/login`, so an approved API key takes over from the subscription. If you want requests to use a Claude Console key or a bearer token, set the variable where you run the CLI, such as your terminal or a CI job.